Priya manages projects at a small architecture firm and sits in four or five calls a day. By Friday she can no longer remember which conversation covered the budget change, and she wonders whether she could simply put questions to her past meetings through Claude.

The Claude marketplace has an entry aimed at that wish. Fellow.ai is listed at claude.com/marketplace/plugins/fellow-ai under the tagline "Chat with your meetings to uncover actionable insights." The tagline matches her goal closely, since she wants to ask about meetings in conversation and come away with something she can act on.

To get it, Priya opens claude.com/marketplace/plugins/fellow-ai and selects the "Add to Claude" link on the page, which opens in a new tab. Fellow.ai can be added to Claude from that listing.